**How Anthropic learns which S3 bucket is yours**

Sealed Safety Data can be kept in an Amazon S3 bucket that you own, through the customer-owned storage feature of Enterprise Frontier Safeguards (EFS), which is in beta. Anthropic has to be told which bucket that will be. With the Admin API, you do so by sending a registration request that identifies the bucket. What the request creates is an entry on Anthropic's side, distinct from the bucket in your AWS account, and the API calls that entry an External Storage.